An operations engineer at a small agency has just added a hosting plugin to Claude Code and asks a practical question: how does Claude get permission to act on the agency's Hostinger account?

The Hostinger Connector plugin accepts two ways of authenticating. The first is a browser sign-in using OAuth, an authorization method in which the user logs in through a web page. This happens on first use of the plugin. The second is an API token: the engineer obtains one from Hostinger's hPanel and sets it as `HOSTINGER_API_TOKEN`. The two are alternatives, so the engineer can either complete the OAuth sign-in in the browser or supply the hPanel token before asking Claude to work with the account's sites, domains or servers.